While writing his first plugin for his team, a backend developer reads existing commands to see what their authors put in the block of settings at the top of each file. That block is called frontmatter, and it sits between two `---` lines before the instructions. He opens `commands/maker-setup.md` in the cwc-makers plugin of the anthropics/claude-plugins-official repository, which defines the `/maker-setup` command for onboarding a Cardputer-Adv. Its frontmatter has two fields, a description and `disable-model-invocation`, which is set to `true`:

```
---
description: Onboard a Code-with-Claude Makers Cardputer — fetch the build-with-claude repo, flash firmware, and install the Claude Buddy apps.
disable-model-invocation: true
---
```

The plugin's README describes `/maker-setup` as the intended entry point, which the user types after plugging in the device, and says that the plugin's skills are also auto-triggered by Claude when relevant.